**What `skills/get` returns over MCP**

The `skills/get` method of the Model Context Protocol (MCP) Skills extension answers with a single skill entry placed under `result.skill`. That entry has the same shape as an item returned by `skills/list`: a `uri`, the `frontmatter`, and `resources` (the file manifest, or `"dynamic"` for generated content). Next to it, the result carries `resultType: "complete"` and the cache fields `ttlMs` and `cacheScope`. Besides first-time lookup, clients can call `skills/get` to refresh an entry that they already hold.